Readable thinking summaries from Claude Opus 5.6 take one argument in the Anthropic Python SDK:

```python
import anthropic

client = anthropic.Anthropic()
response = client.messages.create(
    model="claude-opus-5-6",
    max_tokens=16000,
    thinking={"type": "adaptive", "display": "summarized"},
    messages=[{"role": "user", "content": "Plan a no-downtime move of a 2 TB orders table."}],
)
```

From a terminal, the same Messages API request is written as YAML with `model: claude-opus-5-6`, `max_tokens: 16000`, `messages`, and a `thinking:` key that nests `type: adaptive` and `display: summarized`. That YAML goes in a heredoc opened by the CLI command `ant messages create <<'YAML'`.